**Is Anthropic's "Complete Guide to Building Skills for Claude" only for developers? I'm not one, just a heavy Claude user.**

No, developers are only one of three audiences the guide names. The first is developers who want Claude to follow specific workflows consistently. The second, which matches your description, is power users who want Claude to follow specific workflows. Third are teams looking to standardize how Claude works across their organization. For all three groups the subject is the same: skills, which are sets of instructions packaged as simple folders that teach Claude how to handle particular tasks or workflows.